Marisol runs a small furniture workshop and already uses Claude to draft customer messages. She still has to copy each draft into her mail program or phone and send it herself, and she wants to know whether Claude could do the sending too.

Bird, a plugin listed in the Claude marketplace, is built for that. With Bird connected, Claude can send email, SMS and WhatsApp messages, place calls, verify users and run an agent's inbox. Bird's listing describes the product as "the communications infrastructure AI agents operate," meaning the layer through which an AI agent actually reaches people.

To start, Marisol opens Bird's page in the Claude marketplace, chooses "Add to Claude" and signs in with Bird when she connects. Claude then has the messaging and calling tools that her Bird account permits.